**Background session: where its configuration comes from**

A background session in Claude Code is a full conversation that keeps running without a terminal attached. You manage these sessions in agent view, a research preview that opens with the command below. Each background session takes five things from where and how you dispatched it: its settings, its provider, its permission mode, its model, and its effort. The directory, the shell, and the method you use to dispatch therefore shape how the session is configured.

```bash
claude agents
```